Suppose a service account has to fetch usage or cost reports, or call the beta Safety Cases API, on Claude Models on Google Cloud (Anthropic managed). If you choose its access from the platform's three predefined IAM roles, two of them won't work for these requests. The single predefined role that allows usage, cost, and Safety Cases API calls is `roles/claude.admin`.